`API key has been deactivated.` is the Claude Compliance API's 401 message (type `authentication_error`) for a key that has been disabled or deleted. The same text covers both states, but the fix differs. A key that was only disabled can be re-enabled, after which the request can be resent. Deletion is permanent: a deleted key cannot be restored, so the integration needs a newly created key.